**Q: Does somebody have to manually give a seat to each new person who joins an organization in Claude for government?**

Not necessarily. When a routing rule on the **Identity and access** page of the tenant admin portal places a new person in an organization, that person can be given a seat automatically. A seat is what entitles one person to use Claude, and each seat belongs to a seat tier. For tiers that come from a billing account's pool, remember that an organization can place people on a tier only while it holds seats on it. Tenant administrators set those allocations on the **Seats** page.